Five days remain before a Model Context Protocol (MCP) specification release when a server author reports a critical security vulnerability in the frozen text. A normal vote lasts seven days and the usual review period has closed, so she fears the flaw will ship.

SEP-3398, the MCP process proposal accepted 2026-10-14, provides emergency votes for hard freeze, the month before release when only critical security or release-blocking defects can be changed. These votes may be held and concluded outside the Core Maintainer review window. When needed, the primary release manager may shorten the seven-day voting period, telling every eligible Core Maintainer the deadline and the reason. The bar for approval does not drop: more than half of all eligible Core Maintainers must vote in favor, and abstentions and absences do not count as approval.